Asking for a scope that an OAuth app doesn't have makes `auth.claude.com` refuse the pushed authorization request with `invalid_scope`. For that reason, a Linked billing app (Claude Platform OAuth, beta) needs its permissions updated before customers on the deprecated `org:billing_attribution` scope can approve again and receive tokens of their own. A person with the Admin role opens the app's **Permissions** tab in the Claude Console and enables two things: `billing:attribution`, found under **Billing**, and **Offline access**. Requests sent in the few minutes after the change are also refused, so wait and resend them.